Timing figures for a Managed Agents thread on Amazon Bedrock (beta, Claude API) appear as three numbers in seconds in the example response: `startup_seconds`, `active_seconds` and `duration_seconds`. A client finds them by calling `GET /anthropic/v1/sessions/{session_id}/threads/{thread_id}`, the Get Session Thread (Amazon Bedrock) endpoint, and reading the object named `stats`.